**I'm writing a type for the JSON that comes back when I pause a Claude deployment. Which top-level fields should I expect?**

Anthropic's example response for the Pause Deployment endpoint (`POST /v1/deployments/{deployment_id}/pause`, Claude Managed Agents beta) is a `BetaManagedAgentsDeployment` object with 18 top-level fields.

Identity and labels are `id` (prefixed `depl_`), `type` (the value `"deployment"`), `name`, `description` and `metadata`. Configuration appears in `agent`, `environment_id`, `vault_ids`, `resources`, `initial_events`, `schedule`, `budget` and `async_tools`. State is given by `status` and `paused_reason`. The timestamps are `created_at`, `updated_at` and `archived_at`.

Allow for nulls in your type, because both `paused_reason` and `archived_at` are `null` in that example. It also shows `resources` as an empty array and `metadata` as an empty object.